`/discord:configure clear` removes the bot token saved by the Discord plugin for Claude Code. The `configure` skill does this by deleting the `DISCORD_BOT_TOKEN=` line from `~/.claude/channels/discord/.env`. If that line is the only one in the file, the skill deletes the whole file instead.

```
/discord:configure clear
```